`organization_ids[]` is the single extra filter that the Claude Compliance API permits alongside `order_by=updated_at` on `GET /v1/compliance/apps/sessions/remote`, its list of cloud-run sessions. That order also requires a lower bound, `updated_at.gte` or `updated_at.gt`, and the lower bounds in turn work only under that order. A bound sent with another order gets this 400 `invalid_request_error`:

```text
updated_at filters require order_by=updated_at, which takes updated_at.gte and updated_at.gt.
```

There are no upper bounds: `updated_at.lt` and `updated_at.lte` are unavailable.